Customer data on Claude's Team and Enterprise plans is, by default, not used for model training. On the certification side, two credentials are named for financial firms considering Claude: ISO 27001 and SOC 2 Type II. The company that holds both certifications and states this default training policy is Anthropic, in its description of Claude for Financial Services.